**Q: I'm new to contributing to anthropic-sdk-java, so sorry if this is basic. There's a lint script in the `scripts` folder. What does it actually run?**

It runs two tools, ktfmt and detekt:

```bash
./scripts/lint
```

In the anthropics/anthropic-sdk-java repository, this is one of three commands listed for iterating on a rule in `anthropic-java-detekt-rules`, the module that holds the SDK's custom detekt rules for its "Kotlin source, Java callers" interop conventions. The other two do different jobs. `./gradlew :anthropic-java-detekt-rules:test` runs the unit tests for the rules, and `./scripts/detekt-baseline` regenerates the baseline files at `config/detekt/baseline-*.xml`.